Each close, a staff accountant named Dev builds his adjusting entries by copying an old spreadsheet, overwriting the accounts and amounts, and then hunting for the backup that justifies each line. Twice now his reviewer has returned entries because the support was missing.

The /journal-entry skill in Claude Cowork addresses this work directly. It comes with the Finance plugin, and it prepares journal entries with proper debits, credits and supporting documentation for month-end close. Dev adds the Finance plugin, points Cowork at the folder holding his ledger exports and journal entry template, and runs /journal-entry. The skill is meant as a starting point, so he can later edit it with his own feedback. If his admin manages plugins and Finance has not been made available yet, the skill will not be there, although an intercompany reconciliation prompt in Cowork works without the plugin.